**Q: Newfront benefit assistant: volume and HR time saved?**

Anthropic's Newfront case study gives a figure for each. On volume, it reports that the benefit assistant, a Claude-powered tool that answers employees' questions about their benefits, handles hundreds of thousands of inquiries annually. On time saved, it says that HR teams recover a full month of productivity per year. The saving comes from the assistant taking on routine benefits questions, a kind of work on which, the case study notes, HR teams have long spent hours answering the same things. Employees get 24/7 access to benefits information, which reduces the burden on HR.